**Post-incident review: Claude API calls stopped after an OpenShift upgrade**

*Background.* Our on-premise OpenShift cluster reaches the Claude API through Workload Identity Federation (WIF). Each pod presents a JSON Web Token (JWT) that the cluster signs, and Anthropic validates the signature against the cluster's key set (the JWKS). The issuer URL `https://kubernetes.default.svc.cluster.local` is not reachable from the internet, so we registered the federation issuer with `inline` keys.

*What happened.* The upgrade rotated the cluster's service account signing key. Token exchanges then began failing with a signature error, because the issuer on Claude Platform still held the old keys.

*A wrong turn.* We spent the first hour checking whether Anthropic could reach our issuer URL. That could not have been the cause. In `inline` mode Anthropic never attempts to contact `issuer_url` and only compares the string with the JWT's `iss` claim. The same behavior lets a private cluster federate, and it means new keys arrive only when we supply them.

*Fix.* We confirmed the issuer URL and fetched the current keys from inside the cluster:

```bash
kubectl get --raw /.well-known/openid-configuration | jq -r .issuer
kubectl get --raw /openid/v1/jwks
```

The second command returns an object shaped like `{"keys": [...]}`. We registered only the contents of the `keys` array and left out the wrapper:

```json
"jwks": {
  "type": "inline",
  "keys": [{ "kty": "RSA", "kid": "...", "n": "...", "e": "AQAB" }]
}
```

Exchanges resumed once the new JWKS was pushed.

*Follow-up.* Signing key rotation is rare and typically happens only during cluster upgrades, but updating inline keys is our job, and failures continue until we do it. The upgrade plan now has a step that refetches the JWKS and updates the issuer.